**Q: I removed someone from a mapped directory group, sync ran, and they still have the same seat tier in Claude for Government. Shouldn't leaving the group drop the tier?**

Not if the tier is self-managed and has no seat limit. Claude for Government release 2026.09.29.1 changed directory sync so that a member who leaves a group mapped to a self-managed seat tier with no seat limit keeps that seat tier. They stay on it until another group's mapping or an admin moves them. To change this person's tier, add them to a group that maps to a different tier, or have an admin move them.